A nonprofit's sole developer has moved its volunteer-staff sync onto a fresh credential after a colleague left. The old credential for the nonprofit's Claude Enterprise organization is unused but still valid, and she cannot find where to get rid of it.

Old Admin API keys for a Claude Enterprise organization can be deleted in either of two places:

* The **Keys** section of the API settings page in claude.ai, at https://claude.ai/admin-settings/api-access. In the claude.ai interface, this page is **API** under **Organization settings**.
* The API keys page of admin.claude.com, at https://admin.claude.com/api-keys.

The deletion matters because a key created in claude.ai does not expire and its secret works for anyone with a copy, including the former colleague. Her sync already uses the replacement key, so deleting the old one is the remaining step.